An IT administrator at a logistics firm wants developers to use Claude Code only in sessions they are watching, with nothing sent off to run in the background. So far she has relied on a note in the team handbook.

Claude Code has a Boolean setting for this, `disableAgentView`. Setting it to `true` switches off background agents and agent view, which covers `claude agents`, `--bg`, `/background`, and the on-demand supervisor.

```json
{
  "disableAgentView": true
}
```

The key works in user, project, local, or managed settings, so an individual can use it for themselves. To enforce it across the organization, she places it in managed settings, the ones an organization deploys. When the key is unset, which is the default, or set to `false`, agent view is available.